A shell left over from storage setup still holds an admin token, and a developer at a construction bid-estimating company plans to reuse it to add the first contractor as a client. The token came from `ant auth login --profile admin --admin` and was needed to save buckets and keys.

Onboarding uses a different credential. With Enterprise Frontier Safeguards (EFS), the beta feature (Preview on Google Cloud) that keeps retained prompts and responses in the platform's own bucket, this switch comes before the first end customer on Claude Models on Google Cloud (Google managed). The developer clears the environment variable:

```bash
unset ANTHROPIC_AUTH_TOKEN
```

Next, she leaves the admin profile in the `ant` CLI. She then either signs in with the CLI to the default workspace or uses another credential for onboarding calls, such as creating the contractor's user profile.